Prompt caching came with two stated savings when its beta header requirement ended on December 17, 2024: costs reduced by up to 90 percent and latency reduced by up to 80 percent. The Claude API feature achieves this by caching and reusing prompt content. Both percentages were given as upper limits. The feature had been in beta since August 14, 2024.